A product manager at a small software firm has a release date six weeks away and no written plan for promoting it. Her team keeps asking who the release is for, what to say, where to say it and how they will know it worked.

The `/campaign-plan` command in the Marketing plugin for Claude produces a document that answers those questions. It generates a full campaign brief with six parts: objectives, audience, messaging, channel strategy, content calendar and success metrics. Audience covers who it is for, messaging covers what to say, channel strategy covers where, and success metrics cover how results are judged.

She starts it in Claude with:

```
/campaign-plan
```

A product launch like hers is one of the command's intended uses. Others include planning a lead-gen (lead generation) push or an awareness campaign.